# How to change, remove and rename resources managed by `ant apply`

`ant apply` is the `ant` CLI command (version 1.30.0 or later) that keeps Claude API resources in sync with files. Its lockfile, `claude-lock.json`, records which resource each file created.

**Reapply after an edit.** Run the command without arguments:

```bash
ant apply
```

Every file that the lockfile tracks is reconciled. In a terminal, the command also lists resource files under the lockfile's directory that aren't tracked yet, and offers to add them.

**Clear a setting.** Delete the field from the file and apply. The value is cleared on the resource when the API allows clearing that field. Two kinds of field keep their current value: those you never set, and those the API can't clear.

**Remove a resource.** Deleting the file produces a warning, and the resource stays in place. To remove it, run:

```bash
ant apply --prune
```

Pruning archives the resource, except for a skill, which is deleted.

**Rename a file.** Moving `agents/reviewer.md` to `agents/code-reviewer.md` declares a new agent. The agent created from the old file name remains until you prune.

**Bring in an agent built elsewhere.** Writing a file that describes an existing agent does not attach the file to it. Only lockfile entries are managed, so `ant apply` can't adopt something created in the Claude Console or with `ant beta:agents create`, and applying the file creates a second agent. For an agent built in the Console, download it with **Export as code**. That download ships with a `claude-lock.json` of its own, so applying it updates the resources you built in the Console.